The Morningstar connector, as its Claude marketplace listing describes it, "makes it simple to power your AI apps and tools with Morningstar's trusted content." The listing says that the connector gives access to a library of AI-ready capabilities and that this library is growing. Three kinds of content are named as part of it: global analyst research, market analysis, and key investment data.